# Briefing: Four Chat Events in the Zoom Video SDK for Web

The chat guide in the partner-built Zoom plugin for Claude handles four events, each subscribed to with `client.on(...)` on the main SDK client.

**`chat-on-message`** delivers an incoming message. The payload gives the message's `id`, its text in `message`, a Unix `timestamp` and the boolean `isPrivate`. The `sender` is `{ userId, name, avatar }`, and the `receiver` is `{ userId, name }` or the value `'everyone'`.

**`chat-privilege-change`** reports the new setting for who may chat, in the field `chatPrivilege`. When that value is `ChatPrivilege.NoOne`, the plugin's example turns off the chat input and displays "Chat has been disabled by host". Any other value leads it to enable the input.

**`chat-file-upload-progress`** tracks uploads. A file is sent to one user with `await chatClient.sendFile(file, userId)` on the chat client, a call that returns a function for cancelling the upload. The event carries `fileName`, `fileSize`, a percentage in `progress`, and a `status` such as `'success'` or `'fail'`.

**`chat-file-download-progress`** tracks downloads with `fileName`, `progress`, `status` and `fileBlob`. The file is ready once both conditions in this check hold:

```javascript
client.on('chat-file-download-progress', (payload) => {
  const { fileName, progress, status, fileBlob } = payload;
  console.log(`Download ${fileName}: ${progress}%`);

  if (status === 'success' && fileBlob) {
    const url = URL.createObjectURL(fileBlob);
  }
});
```

The guide's example class `ChatManager` subscribes to all four when its `init()` runs, between getting the chat client and loading history with `getHistory()`. It passes the events to `onMessageReceived`, `onPrivilegeChange`, `onUploadProgress` and `onDownloadProgress`, handlers that the app is expected to override, and the app also implements `renderMessages`.